Named `anthropic-thinking-prefix-mismatch`, this Claude API response header accompanies some responses that report a dropped thinking block, and some 400s returned in `error` mode (`prefix_mismatch_behavior` set to `"error"`). It concerns preserved thinking, the check on models such as Claude Fable 5.2 that binds a thinking block to its conversation. Anthropic has not published the header, it may change or stop without notice, and streamed responses can miss it. Use it as a second check when it is there, and never make code depend on it.